**Someone in a forum claimed that requests using effort fall outside zero data retention. Accurate?**

No. The effort parameter, which controls how many tokens Claude spends on a response, is eligible for zero data retention. The eligibility comes with one qualification: restrictions apply to Covered Models. Effort is also eligible for HIPAA.

The endpoint these statuses apply to is `/v1/messages` with `effort`, such as this call in the Python SDK:

```python
client = anthropic.Anthropic()

response = client.messages.create(
    model="claude-opus-5-6",
    max_tokens=4096,
    messages=[{"role": "user", "content": "Compare queues and event streams"}],
    output_config={"effort": "low"},
)
```

Check whether your model counts as a Covered Model before treating the zero data retention eligibility as unrestricted.